**Q: If I chat with Claude and narrow down what the check should cover, I'm hoping none of that back-and-forth shows up in the finished documents. Is that the case?**

Yes, that is what Anthropic's k12-check-for-understanding skill requires. Both the student file and the teacher file are to read as though the check simply exists. Phrases like `Confirmed with teacher`, `by teacher request` and `as you asked`, and any badge holding them, are treated as the conversation showing through the artifact. The same goes for any trace of the checks Claude ran before delivering.

The focus of the check is written as a fact about the mathematics. The skill's example is "Two components: identifying coin values, and adding a mixed set of coins", which makes no mention of who asked for it.